Anthropic's Cyber Verification Program is the route through which a U.S. public sector security team applies to use Claude Mythos 5.2 in AWS GovCloud (US). The team's account owner or admin submits the application on behalf of the team. Anthropic named this as the starting step in its November 30, 2026 announcement of the model's availability through Amazon Bedrock.